**Q: I deleted a Cowork thread from its menu in the project. Can I assume that the kept files match the originals exactly if I saw no message?**

Not always. When the project keeps a deleted thread's files, some of them, such as hidden ones, are renamed, and links to other files are left out. Claude Desktop tells you after the delete if that happened. The exception is a thread file that is open in another program: the delete can then fail after the files were kept, and you don't get that notice. This concerns Cowork projects with threads, which exist when your organization deploys Claude Desktop with its own model provider and has turned on the project coordinator.